**Q: Just installed the Product Counsel Plugin from claude-for-legal. What do I run first, and what happens when I do?**

Start with the cold-start interview:

```
/product-legal:cold-start-interview
```

This first step in Anthropic's claude-for-legal Product Counsel Plugin connects to your launch tracker (Jira/Linear) and reads ten of your past launch reviews. From those it learns what your company actually blocks versus what it waves through. The result is a risk calibration table, a record of your company's risk judgments that every other skill in the plugin reads from, including launch review and the quick triage skill.